**How to retry adding an encryption key on claude.ai**

Adding a customer-managed encryption key (CMEK) on claude.ai runs a check on the key. It is the same check as **Verify** in the Claude Console and the Admin API's validate call. If it fails, claude.ai shows:

```text
The encryption key couldn’t be added.
```

**Find the cause first.** Because the message reports a failed check, the explanation is among the verification failure causes for your provider: AWS KMS, Google Cloud KMS, or Azure Key Vault. Examples include a wrong organization ID in an AWS key policy's `org_uuid` condition, a disabled primary key version on Google Cloud KMS, and an Azure role assignment that needs a few more minutes to take effect.

**Then retry.**

1. Click **Add key** again. The dialog box reopens holding the details you entered earlier.
2. Select the checkbox.
3. Click **Continue**.
4. Click **Add**.

**Read CloudTrail with care if the key is in AWS KMS.** On Claude Platform and Claude Enterprise, Anthropic checks the key every time you verify it, attach it to a workspace, or view it on claude.ai. Four access-denied errors land in CloudTrail per check, and they are an expected part of it. While hunting for the reason an add failed, set those entries apart so that you don't mistake them for the cause. Simply looking at the key on claude.ai produces another four.